Model support for mid-conversation system messages (system instructions added after a conversation has begun) is identical on the Claude API and on Claude Models on Google Cloud (Anthropic managed). The Messages API and Managed Agents both offer the feature for these models:

- Claude Fable 5.2, Claude Fable 5.1, Claude Fable 5
- Claude Mythos 5.2, Claude Mythos 5.1, Claude Mythos 5
- Claude Opus 5.6, Claude Opus 5.5, Claude Opus 5, Claude Opus 4.8
- Claude Sonnet 5.6, Claude Sonnet 5.5
- Claude Haiku 5.5